Requests for new tool integrations at HubSpot arrived through ServiceNow and Asana tickets, while related questions came in on Slack, approvals were tracked in Google Sheets and the security review team needed coordination. The person juggling this during HubSpot's Claude Cowork rollout, Central AI Product Manager Kathie Lui, called the problem connector sprawl: "the same kind of work happening in four different places." By her account, the first tool able to sit on top of all the others was Cowork itself.